`managed` is the one Claude Code plugin scope that you can update but not install to. It is accepted, alongside `user`, `project`, and `local`, by the `--scope` flag (short form `-s`) of `claude plugin update`, as in `claude plugin update formatter@my-marketplace -s managed`. Leaving the flag out lets Claude Code v2.1.281 or later detect the scope itself, looking at local, project, user, and managed in that order. Earlier versions fell back to `user`.